Trimming to discriminating cases means iterating on only the eval cases that distinguish between the Claude API configurations being compared. It comes with a condition: a confirmation run on the full case set must follow at the end. It is one of two further levers for an eval with too little resolution to detect the change of interest, offered after more reps (repeat runs per case) and more cases. The other is replacing a binary metric with a pairwise or continuous one.